Midway through a Slack thread about a dashboard bug, Oliver realizes that the cause lies upstream, in a codebase Claude isn't working in. He would like to keep the conversation going and have Claude look there too.

Claude Tag can take on another repository mid-thread. Oliver asks Claude to add it:

```
@Claude add acme/data-pipeline
```

Claude posts a **Confirm** button, and Oliver selects it to confirm the addition. The button's appearance doesn't prove that the repository is available: if the repository isn't allowed for this channel, Claude tells him after he confirms. This route suits a thread that needs another repository. When Claude started in the wrong repository because the request named none, the fix is a new thread with the right one named in the first message.